An agent that calls tools to finish a clearly bounded job, a service that interprets a chart image, and a script that analyzes a dataset all match the typical uses of one Claude model. Repairing bugs, producing targeted code, and creating content belong on the same list. The model built for this well-scoped coding, agent, and enterprise work is Claude Sonnet 5.6, whose tagline is "the best combination of speed and intelligence."